**Uploading files to Claude one by one is tedious. Can I just point it at a directory?**

You can, using Add folder. It sits in the + menu of the Claude desktop app, and it hands Claude an entire folder on your computer in place of individual uploads. Access goes in both directions: Claude reads from the folder and can also save into it. Two conditions apply. Add folder is a feature of the desktop app, the version of Claude's chat that runs on your computer, and it is available on paid plans.